A Zoom bot that arrives at a meeting ahead of the person it represents will be unable to get in, so it has to keep trying until that person joins. The Linux Meeting SDK bot guide in the partner-built Zoom plugin treats join retries as essential for exactly this reason. The rule comes from the OBF token, which lets the bot join "on behalf of" a user and works only once that user, the token's owner, is in the meeting.